The Beautiful.ai MCP connector, which builds and edits presentations in the chat, lists six search tools on its Claude marketplace page. Each name starts with `find_`:

```
find_image_asset
find_presentation_templates
find_presentations
find_shared_slides
find_team_slide_templates
find_workspace_users
```

Together they form the search group within the connector's full tool list.